Employees often ask where their earlier chats and Cowork sessions went after a Claude Enterprise rollout. Both come along with them. Sessions they ran locally are the exception and remain on the machine that ran them, so a local session from a work laptop stays on that laptop. This is how history is handled when an organization switches to unified Claude, which joins chat and Cowork into a single experience.